**Q: Which version of the Anthropic PHP SDK do I need before I can touch Claude Managed Agents at all?**

Version 0.12.0 is the earliest one. That release of the Anthropic PHP SDK (anthropic-sdk-php) came out on 2026-04-08 and added support for Claude Managed Agents. A project still on 0.11.0, released on 2026-04-07, predates that support.

Some Managed Agents capabilities arrived in later PHP SDK releases, so 0.12.0 may not cover what you plan to build. For example, 0.20.0 (2026-05-06) added multiagents and outcomes, webhooks and vault validation, and 0.29.0 (2026-06-09) added deployments and environment variable credentials.